Two teams at a regional bus operator share one Claude API account. One summarizes rider feedback, the other answers timetable questions. A developer pulls usage totals per model and starts estimating what could be saved by deferring non-urgent work. She cannot tell whether the feedback team already did that last year.

A profile grouped by model hides this. It adds up every request to a model, whether or not the request was batched. Grouping the Claude usage data by `service_tier` separates them and shows which traffic already goes through batch processing. That matters because the batch savings ceiling is 50% of standard-tier spend that nobody is waiting on, and traffic that already batches has no discount left to claim. After that grouping, she can look for scheduled spikes with a finer `time_bucket_width` and ask both teams which remaining requests can wait.